When a plugin in the Claude marketplace carries the Verified developer tier, Anthropic has verified the identity of the developer it comes from. One plugin with this tier, filed under both the Marketing category and the APIs category, is the Quora advertising plugin from Automations.app, named Quora Ads Optimizer - Automations.app.